**The `relevance` block in a Claude Code marketplace entry**

`relevance` is a block that a marketplace owner adds to a plugin's entry in `marketplace.json`, the catalog file of a Claude Code plugin marketplace. It holds the signals that identify a kind of project, and it lets Claude Code suggest the plugin when a project matches them. The block is not enough by itself. Users see the suggestions only if an admin has listed that marketplace in `pluginSuggestionMarketplaces`.